The Moda plugin for Claude creates presentations, and those presentations export natively to either of two destinations: PowerPoint or Google Slides. Presentations are the first item among the kinds of work named in Moda's Claude marketplace listing, whose tagline also opens with the words "Fully editable PowerPoints." Claude builds the deck on Moda's design canvas, where text and layers are editable.